**Managed laptops that disregard the desktop app's policy**

Rashid supports a marketing group whose laptops run Claude Desktop and nothing else from Anthropic. IT pushes managed settings to those machines, and the company routes requests through a Claude apps gateway, the self-hosted service that serves policy to Claude Desktop. He notices that some restrictions aren't taking hold.

The cause involves parent settings, meaning the settings that an app such as Claude Desktop passes along when it starts Claude Code. When an admin source supplies a machine's managed settings, Claude Code can ignore parent settings unless the administrator opts in. Machines that only run Claude Desktop need that opt-in, `parentSettingsBehavior: "merge"`, deployed with the gateway login keys:

```json
{
  "forceLoginMethod": "gateway",
  "forceLoginGatewayUrl": "https://claude-gateway.internal.example.com",
  "parentSettingsBehavior": "merge"
}
```

The opt-in isn't available on fleets whose `policyHelper` supplies managed settings.